**Questions and answers: replaying Dickson Tsai's Claude Code talk**

*Is there a recording of Anthropic's 2026 developer conference in San Francisco?*
Yes. The event, named Code w/ Claude 2026 San Francisco, was recorded, and Anthropic describes the material as "ready to replay." It consists of keynotes, demos and conversations with the teams behind Claude.

*Which session summarized what was new in Claude Code?*
The session called "What's new in Claude Code" did. Its page on claude.com, at https://claude.com/code-with-claude/session/sf-whats-new-in-claude-code, offers a "Watch recording" option.

*Who gave the talk?*
Dickson Tsai presented it. Tsai was listed as a speaker from Anthropic.

*When and where was it held?*
The date was May 6, 2026, and the city was San Francisco, USA. On the schedule, the session began at 10:30AM and ended at 11:00AM.

*What was it meant to cover?*
Anthropic billed the session as a summary with three parts: what shipped in Claude Code, why the company built it, and how to get started.

*How long was the summary supposed to be?*
The description gave its length as twenty minutes, shorter than the half-hour slot that the session held at Code w/ Claude 2026 San Francisco.